A recipe-import app extracts ingredients with Claude Haiku 4.5. Its developer wants a second opinion during tricky imports and tries having another Haiku 4.5 instance supply it. The API rejects the request with a `400 invalid_request_error`.

The feature involved is the advisor tool (beta on the Claude API), where an executor model does the task and consults an advisor model. Haiku 4.5 is limited to the executor role. No executor accepts it as advisor, not even Haiku 4.5.

Claude Haiku 5.5 can fill the advisor role for five executors: Claude Haiku 5.5, Sonnet 5, Opus 4.6, Sonnet 4.6 and Haiku 4.5. The developer keeps `claude-haiku-4-5-20251001` as the top-level `model` and changes the Python tool definition:

```python
tools = [
    {
        "type": "advisor_20260301",
        "name": "advisor",
        "model": "claude-haiku-5-5",
    }
]
```